A `/.well-known/oauth-authorization-server` document edited as split metadata, for OAuth through an MCP tunnel in Claude Enterprise, mixes two hostnames:

```json
{
  "issuer": "https://auth.abc123.tunnel.anthropic.com",
  "authorization_endpoint": "https://sso.example.corp/authorize",
  "token_endpoint": "https://auth.abc123.tunnel.anthropic.com/oauth/token",
  "registration_endpoint": "https://auth.abc123.tunnel.anthropic.com/oauth/register",
  "code_challenge_methods_supported": ["S256"]
}
```

In this excerpt, `issuer`, `token_endpoint`, and `registration_endpoint` use the tunnel hostname of the route to the authorization server, which is Claude's path to it. `authorization_endpoint` uses a hostname that members' browsers can reach. `S256` remains in `code_challenge_methods_supported`.